Two files named `ca.crt` sit on the laptop of a developer who connects Claude to a newspaper's photo archive. She needs to know whether the one she signs with is the same one her organization's Owner uploaded, and matching file names prove nothing.

A fingerprint, a hash that identifies a certificate, settles it. For an MCP tunnel in Claude Enterprise with your own certificates, the tunnel's page in claude.ai lists each certificate authority (CA) with its fingerprint. With OpenSSL 3, she prints the SHA-256 fingerprint from the directory that holds `ca.crt`:

```bash
openssl x509 -in ca.crt -noout -fingerprint -sha256 | cut -d= -f2 | tr -d : | tr A-F a-f
```

The pipeline keeps the value after the equals sign, removes the colons, and lowercases the hex letters. She then compares the result with the full fingerprint that an Owner copies from **Certificates** on the tunnel's page.